A cooking instructor finds that the on-screen words cover the cutting board at the bottom of her video. She wants them at the top, on a dark backing, without an outline or bouncing.

`quickdesign video subtitle` in the QuickDesign CLI has override flags that apply on top of a style preset:

```bash
quickdesign video subtitle ./final.mp4 \
  --position top \
  --background-color black \
  --background-opacity 0.5 \
  --stroke-width 0 \
  --no-animation \
  -o ./final-custom.mp4 --wait
```

`--position` takes top, center or bottom, and `--y-offset` shifts the text vertically, with positive values moving it down. `--background-opacity` runs from 0.0 to 1.0, `--stroke-width 0` means no outline, and `--no-animation` disables the bounce-in animation. The remaining overrides are `--language`, `--font` (any Google Font name), `--font-size`, `--font-weight` (normal, bold or black), `--color`, `--highlight-color`, `--stroke-color` and `--words-per-line`.